Two minutes and a single opening are all that the printed link to a Claude Managed Agents session viewer allows. After you have used it, reloading that same tab still works. For another tab or another browser, a fresh link is needed, and rerunning the command produces one. The link comes from `ant beta:sessions connect --web` in `ant` CLI 1.32.0 or later, which also opens it in your browser automatically unless you pass `--no-browser`.